**What happens to dollar tokens typed as skill arguments**

Claude sees `Summarize $ARGUMENTS from yesterday` when a Claude Code skill with the body `Summarize $0` is invoked as `/summarize "$ARGUMENTS from yesterday"`. The typed value fills `$0`, and no second expansion of argument placeholders takes place, so `$ARGUMENTS` or `$1` in the value remains literal. That protection doesn't extend to every dollar token. Once the arguments are in place, Claude Code goes on to replace `${CLAUDE_*}` variables, `${CLAUDE_SKILL_DIR}` among them.